**Q: As a math coach, my understanding is that Anthropic's `k12-lesson-differentiation` skill keeps the hardest part of a standard in the below-level version too. Have I got that right?**

Yes. Rule R2, standard scope preservation, in the skill's math reference requires every level to address the original standard, with every element of that standard in play across all levels, including the hard cases. The rule gives its reasoning directly: the standard's hardest case "is exactly what below-level students most need to encounter with scaffolds, not the case to drop." It adds that reducing the standard's cognitive scope for below-level students is not differentiation. Below-level students get scaffolds for the hard case instead of having it removed.